An end-to-end review of a Google Analytics 4 (GA4) property touches many parts of its setup. Property settings, data streams, enhanced measurement, data retention, key events, custom dimensions, the Google Ads link and internal traffic are all among the items examined by one skill available to Claude. That skill, ga4-property-audit, comes with the plugin Google Analytics Skills by PaidSync.ai.